Players of a card game can pay in its web shop, but the studio's server engineer has nothing in place to hear from Xsolla when a purchase goes through or is reversed. She needs a receiving backend and a way to check that it works. The `webhooks-impl` skill in the Xsolla AI Toolkit, a Claude marketplace plugin, implements and validates the backend that receives Xsolla webhooks for a headless web shop. These webhooks are server-to-server notifications. Among those the skill covers are `user_validation`, `payment` / `order_paid`, and `refund` / `order_canceled`. For the engineer, completed purchases correspond to the `payment` / `order_paid` pair and reversals to `refund` / `order_canceled`. The skill handles both halves of her task, building the receiver and validating it.